**Removing an upload from a chat that runs code**

*Hi, I'm fairly new to the Compliance API. One of our Claude Enterprise users uploaded a CSV to a claude.ai chat where Claude could run code on it. I called Delete file on the upload and it succeeded. Am I done, or is something still hanging around?*

One copy is still there. When a file is uploaded to a chat with code execution on, the chat keeps a copy of it for running code, and Delete file does not remove that copy. The way to delete it is to delete the chat. If several chats use the file, delete each of them. Chat deletes through the Compliance API are permanent, with no recovery window, so check the list of chats first.